A prompt caching read on Claude Opus 5 is billed at $0.50 per million tokens (MTok), one tenth of the model's $5 / MTok base input price. The 10% ratio is not universal, because cache read pricing differs by model. Claude Opus 5.6, Claude Opus 5.5, Claude Sonnet 5.6 and Claude Sonnet 5.5 charge 5% of their base input price. Claude Fable 5.2, Claude Mythos 5.2, Claude Fable 5.1 and Claude Mythos 5.1 charge 2.5%.